While reviewing outbound traffic, a security engineer named Hana notices that her company's MCP client is making web requests nobody asked for. The cause is its schema validator, which downloads any schema fragment that a schema points to by address.

JSON Schema 2020-12 lets the `$ref` keyword point at an absolute URI, but the Model Context Protocol (MCP) specification 2026-07-28 says implementations must not automatically dereference `$ref` values that resolve to a network URI. The rule also covers references that look local. A relative `$ref` such as `address.json` resolves to a network address when it sits under an `https:` `$id`, so it must not be fetched automatically either.

Hana turns off automatic fetching. When a schema then fails to validate because an external `$ref` stays unresolved, the implementation should reject that schema rather than silently treat it as permissive.